**Restricting which models reach a gateway upstream**

To keep a particular upstream of the Claude apps gateway from receiving models it should not handle, an operator can name the models allowed there. Failover respects the same restriction, so an unlisted model is not sent to that upstream as a fallback. An entry may contain one `*`, which works as a wildcard. Claude Code 2.1.295 (October 8, 2026) introduced this for all upstreams as the optional per-upstream `models` list.